A quilting-pattern catalog keeps a copy of every picture that it fetches, so its Python importer already pulls down each JPEG. The developer wants to hand those same bytes to Claude Opus 5.6 and is unsure what form they should take in the request.

In the Claude Messages API, an image sent inline uses a `base64` source, and its `data` field takes the base64-encoded image as a string. Fetch the bytes, encode them, and decode the result to text:

```python
import base64
import httpx2

image_data = base64.standard_b64encode(httpx2.get(image_url).content).decode("utf-8")

image_block = {
    "type": "image",
    "source": {"type": "base64", "media_type": "image/jpeg", "data": image_data},
}
```

The `media_type` accompanies the string and names the format. Add `image_block` to a `user` message's `content` array, next to a `text` block such as "Name the shapes in this quilt," and send it with `model="claude-opus-5-6"`.